A hotel's shift-roster builder moves its progress bar forward by counting characters of Claude's reasoning as they stream in. On Claude Opus 5.6 the bar stays at zero and then jumps, and managers assume the tool has frozen.

The request is correct. It passes `thinking={"type": "adaptive", "display": "summarized"}` through the Anthropic Python SDK, which opts in to a thinking summary. On Claude Opus 5.6 and Claude Sonnet 5.6, though, that summary is delivered only when its thinking block finishes, not while the block is in progress. Counting its characters therefore measures nothing until the block ends.

A status label works better, triggered by the event that opens the block in a `client.messages.stream(...)` stream:

```python
for event in stream:
    if event.type == "content_block_start":
        if event.content_block.type == "thinking":
            print("\nWorking out the roster...")
    elif event.type == "content_block_delta":
        if event.delta.type == "thinking_delta":
            print(event.delta.thinking, end="", flush=True)
```